Running the deposition and choosing follow-up questions in the room remain the attorney's work, with the outline serving as a map. Testimony is not forecast either: an outline can prepare for likely answers, yet witnesses surprise. Taking the deposition, predicting the witness's words and deciding what to ask on the fly are the three items listed under "What this skill does not do" in `/deposition-prep`, part of Anthropic's litigation-legal plugin in the claude-for-legal repository.